Concert promoters use a venue-booking agent that checks calendars, capacities and fees through a chain of tool calls. They want to see notes on its progress, so the developer sets `display` to `"updates"` in the `thinking` field. The Claude API answers with a 400 `invalid_request_error`:

```text
thinking.{type}.display: Input should be 'summarized', 'omitted'
```

The feature is the right one. Progress updates are notes between tool calls. On the models that write them, they come back as thinking blocks, which are empty by default. The value `"updates"` is in beta, however, and the request must send the `thinking-display-updates-2026-08-18` beta for the API to accept it.

The same error appears when the `display` value is unknown, so check the spelling too. To proceed without the beta, send one of the values that the error lists: `"summarized"` or `"omitted"`.